Two kinds of extra verification demanded by Microsoft Entra Conditional Access give different error codes in Claude's Microsoft 365 connector. When a policy asks for an external security check, for example terms of use or a third-party multi-factor authentication provider, the code is `AADSTS50158`, and the sign-in log's Conditional Access tab can identify the policy. When a policy demands multi-factor authentication on a request made by Claude's servers, the code is `AADSTS50076`; the member clears it by disconnecting Microsoft 365 and connecting again, and repeat occurrences are addressed in the connector's security guide.